Every morning, a ski resort's app turns raw snow reports into short bulletins, and each call begins with the same 1,500-token style guide. On Claude Haiku 4.5, the developer could never get that guide cached and eventually stopped trying.

The obstacle was the minimum cacheable prompt, the smallest prompt size that prompt caching accepts. Claude Haiku 4.5 requires 4,096 tokens, so the guide was far too short. Claude Sonnet 5.6 requires only 512 tokens, which the style guide clears easily.

After migrating to Claude Sonnet 5.6, the developer can cache the guide as it stands. Teams arriving from Claude Sonnet 5, Sonnet 4.6, Sonnet 4.5 or Sonnet 4 see a smaller drop, from 1,024 tokens to 512. A prompt under 512 tokens is still below the minimum on Claude Sonnet 5.6.